# Troubleshooting entry: Claude Code with Chrome on Windows

**Applies to:** Claude Code on Windows, connected to a browser through the Claude in Chrome extension (version 1.0.36 or later) on a Pro, Max, Ultra, Team or Enterprise plan. Chrome integration isn't supported on Windows Subsystem for Linux (WSL).

**Background:** The first time you enable Chrome integration, Claude Code installs a configuration for a native messaging host, which Chrome reads on startup. On Windows, you can check for it in the Registry under `HKCU\Software\Google\Chrome\NativeMessagingHosts\`. On that first install, Claude Code also opens a browser tab prompting you to connect the extension.

### Symptom: EADDRINUSE
- **Cause:** a named pipe conflict, in which another process is already using the same named pipe.
- **Fix:** restart Claude Code, and close any other Claude Code sessions that might be using Chrome.

### Symptom: the native messaging host crashes on startup
- **Fix:** try reinstalling Claude Code, which regenerates the host configuration.

### Symptom: setup pages fail to open
- **Cause:** before Claude Code v2.1.211, the tab prompting you to connect the extension could fail to open on Windows.
- **Fix:** update Claude Code. To see which version you have, run:

```bash
claude --version
```

### Symptom: `/chrome` shows the extension as "Not detected"
- **Cause:** the Claude in Chrome extension is either not installed or disabled. This one isn't specific to Windows.
- **Fix:** install or enable the extension in `chrome://extensions`.